**Worked example: a side question during a Claude Code session**

A developer is in the middle of a Claude Code session when a quick question about the codebase comes up. Agent view, the session list Anthropic added to the Claude Code CLI on May 11, 2026, gives a way to ask it in a separate session and come straight back. Anthropic described this pattern as one it had seen among early users.

1. The developer presses the left arrow. From any session, that key opens agent view. (From the terminal, `claude agents` opens it too.)
2. In agent view, the developer starts a new session for the question. A related task could be started the same way.
3. Pressing the right arrow returns the developer to the original session and the work in progress.
4. Later, the developer presses the left arrow again. Agent view shows at a glance whether each agent is waiting on the user, still working, or done.
5. Selecting the side session brings up peek, a preview of its last turn, which shows the answer once it has landed.

Suppose the answer in peek leaves the developer wanting to see how the session got there. Peek shows the last turn, so the developer presses enter, which attaches directly to that session and makes its full transcript available to explore.